Anthropic Human Review is a setting that matters for Claude workspaces on Anthropic-managed storage, where Anthropic keeps encrypted copies of prompts and responses. When the setting is on for such a workspace, a small, specialized team at Anthropic can review what automated safety monitoring finds. This differs from Enterprise Frontier Safeguards (EFS, in beta), which uses customer-owned storage and always has Anthropic Human Review turned off.